Deciding what your forward proxy inspects is where the fix begins when the tunnel client in a Claude Enterprise MCP tunnel stack can't trust a certificate. The forward proxy instructions have a step for that choice, named **Choose what the forward proxy inspects**. They later branch at **Continue the deployment**, where the branch for a running stack is the right one for this situation. In the tunnel client's log, the problem shows up as `certificate signed by unknown authority`.